`.addUserMessageOfContentBlockParams(...)` is the content-block call on the beta `MessageCreateParams.builder()` in the Claude Java SDK, the builder used with `client.beta().messages()`. There it takes `BetaContentBlockParam` items, for example an image made with `BetaContentBlockParam.ofImage(...)`. The method name has no "Beta" in it, so `addUserMessageOfBetaContentBlockParams` is the wrong name to call.

```java
// on the beta MessageCreateParams.builder()
.addUserMessageOfContentBlockParams(List.of(
    BetaContentBlockParam.ofImage(BetaImageBlockParam.builder()...build())))
```